Somewhere in the chart settings for a courier firm's route-exception assistant there has to be a line that says which stored credential to use. The developer has a new one in the cluster and needs the running install to move to it.

That setting is `tunnel.connectTokenSecret`, a Helm value of the Claude Enterprise MCP tunnel install. It holds the name of the Kubernetes Secret from which the install reads its connect token. When you create the Secret yourself, the switch goes like this:

1. Record the name currently set in `tunnel.connectTokenSecret` in your values (`values.yaml` by default).
2. Set the new Secret's name there.
3. Apply the change.
4. Wait until no old pod is left and each new pod is Ready, which means connected to Anthropic.

The recorded name is the way back if the new pods don't become Ready, and it identifies the Secret to delete after the old token is revoked.